Pooling on a Claude Team plan combines the Claude API credits of every seat into a single monthly balance, which can't exceed $500 USD. A Standard seat contributes $20 USD and a Premium seat $100 USD. The seats that count are the ones on the plan at the start of the billing month, and that rule covers the very first credit as well. Three Standard seats and two Premium seats give $260 USD a month. With one more Premium seat, the next month's credit becomes $360 USD.